**Connecting Claude Desktop with no new firewall rules or VPN setup**

When a network team asks whether connecting Claude Desktop to company systems means additional firewall rules or VPN configuration, there is an option for which the answer is no. A Model Context Protocol (MCP) server running locally on an employee's machine stays inside the corporate network boundaries and relies on that employee's existing authenticated context. Claude Desktop delivers this kind of local server as a desktop extension.